Before estimating a virtual property tour feature, a tech lead at a real estate agency wants the full list of ready-made call logic that Zoom's React package offers.

`@zoom/videosdk-react`, the official React SDK for Zoom Video SDK, keeps seven custom React hooks in `src/hooks/`:

- `useSession` manages the complete lifecycle of a video session.
- `useSessionUsers` gives real-time access to all participants.
- `useMyself` accesses the local user.
- `useVideoState` manages video capture state and controls.
- `useAudioState` manages audio state, including mute and capture.
- `useScreenshare` manages screen sharing.
- `useScreenShareUsers` gets the users currently sharing their screen.

Two names are easy to confuse when typing: `useScreenshare` has a lowercase "s" in "share", while `useScreenShareUsers` capitalizes it. Chat and recording have no hook among the seven. The Zoom plugin's React hooks reference reaches those through the core `@zoom/videosdk` client, which the lead should include in the estimate.